`store.allow_unencrypted_credentials` (default `false`) lets a self-hosted Claude Managed Agents server on PostgreSQL start without `store.credentials_encryption_key`, in which case it keeps credentials in the database as plain text. The setting doesn't remove the need for an encryption key everywhere. A key is still required in four cases:

* The database has had a key at any point.
* The deployment runs on Docker Compose.
* `git.allowed_hostnames` is set.
* OAuth credentials are stored without a secret manager.